**Our team depends on shared projects in Claude Enterprise. How do we give everyone the same setup in Claude Desktop on 3P?**

Projects in Claude Desktop on 3P (Claude Desktop on a third-party provider) live on each user's computer and aren't shared with other users, so a shared project has no direct equivalent. The recommended replacement splits its contents in two.

Package the shared instructions and reference material as a skill or plugin, then distribute it to everyone. Keep the shared files in the file sharing or repository tools your team already uses. Together these give the whole team the same starting point.